While tuning a reply-drafting feature for a hotel booking app, a developer pastes real guest messages into the playground in the Claude Console to compare prompts quickly. Her organization has a no-storage agreement for its Claude API traffic, and she has been treating these experiments as falling under it.

They do not. Legacy zero data retention (Legacy ZDR) means that Anthropic does not store prompts or responses at rest after the API response is returned, except to comply with law or combat misuse. It excludes any usage in the Claude Console, and that includes the playground.

To keep her prompt tests inside the arrangement, she can send them through the Claude Messages API (`/v1/messages`) from the ZDR-enabled organization, using only features that Anthropic's feature eligibility table lists as eligible. Invented sample messages are a reasonable substitute for playground work.